D&B Risk Analytics is Dun & Bradstreet's risk workflow plugin for Claude, and seven of its 24 listed tools are `RAScoreAndRAtingsTool`, `RACompositeRiskScorecardTool`, `RARiskEngineTool`, `RAFinancialTool`, `RACyberRiskTool`, `RAESGTool` and `RADiversityTool`. The first name is written in the listing with a capital "A" in "RAtings". The listing presents these tools by name, without individual descriptions.